**Desktop extensions and OS-level access**

Desktop extensions, which run locally and connect Claude to tools through the Claude Desktop app, cover two situations where a remote connector is not the choice. The first is a tool that needs OS-level access, such as the filesystem, the clipboard or local processes. The second is a tool that has no cloud version to connect to. In both, availability is limited to Claude Desktop and Claude Code.